**Worked example: a weekly marketing readout in Claude Cowork**

Claude Cowork lets a user schedule a report once and then receive it daily, weekly or monthly. Anthropic illustrates this on the Cowork product page with the following example prompt:

> Every Monday morning, build last week's marketing readout. Pull web views and signups from Amplitude, and the newsletter, social, and webinar numbers from Marketing/Channel-tracker in Drive. Compare everything to the week before. Slide one: company name and the week. Slide two: awareness metrics with anything that moved more than 10% flagged. Slide three: consideration metrics, same flags. Note any trend worth watching and anything you couldn't pull. Save to Marketing/Weekly in Drive.

**The schedule.** "Every Monday morning" sets the cadence. A Cowork task can be scheduled for any cadence and runs unattended, and Cowork keeps going after the user closes their laptop.

**The work.** For a recurring report, Claude pulls the numbers, compares them with the period before and builds the deck. Here the numbers come from two places, Amplitude and Drive, and the earlier period is the previous week.

**Larger jobs.** Cowork splits big projects into chunks that run together, so drafting, researching and organizing can happen at the same time.

**The device.** Cowork runs on web, desktop and mobile with the same Claude on each. Work that starts at a desk can be picked up on a phone.